**Q: Oops, I've been working directly on my repository's default branch, with nothing committed. What happens if I run `/ship` in Claude Code now?**

Before Claude reviews the change, `/ship` can commit your changes, push the branch, and open the pull request as you. When you run it on the default branch, it makes a new branch and switches your checkout to that branch, so expect to be on a different branch afterward.

There are exceptions. In a public repository, `/ship` doesn't commit your changes, so commit them yourself on a branch other than the default branch. In a repository that isn't public, an uncommitted file whose name suggests a secret, such as `.env`, stops `/ship` from committing or pushing anything itself.